# Delivery channel and app version in Claude Desktop on 3P

Managed configuration reaches Claude Desktop on 3P (third-party mode) through an MDM (device management) profile, the local configuration file, a bootstrap server that returns settings, or the Admin Console. For some appearance keys, the channel and the installed version change the result.

The status line key, `sessionStatusLine`, runs a program on the user's device and is marked consent required. When a bootstrap server delivers it, the value takes effect only once the user approves it. The exception is a server whose address was set by machine-scoped device management, and the `trustBootstrapDelivery` key overrides the default. No approval is needed for a value set in an MDM profile, the local configuration file or the Enterprise Admin Console. Version matters too: `platformOverrides`, the attribute that names a different program per operating system, makes an older version reject the whole setting and show no status line. Administrators should add it only after all devices are updated.

The announcement key, `organizationAnnouncement`, has its own MDM rule. Alone in a profile, or there with app-behavior keys only, it leaves other settings in force and wins over the console's message. All devices should be updated first here as well. Such a profile has two further costs. A first profile blocks WSL, a behavior covered under `disableWslSessions`. Placed over a Setup configuration, the profile also takes Code's shell offline on macOS and Linux until Setup sets `allowedEgressHosts`.

Configuration fields can also become deprecated, and the app then warns that the configuration uses one. The boolean `disableConfigDeprecationWarnings`, available since 1.40609.0, hides that in-app warning. It does not silence it completely, because a final reminder still appears during the 24 hours before the cut-off.